An IT administrator needs staff to complete four steps before a laptop upgrade, and her first attempt is one dense block of text. How long should each chunk be, and how should the steps appear? The `draft-announcement` command in the partner-built Slack plugin, published in the GitHub repository anthropics/knowledge-work-plugins, sets both rules for the announcements Claude composes.

Paragraphs stay short, with a limit the command states as "2-3 sentences max." Lists of items or action steps go into bullet points rather than running prose. Applied to the administrator's message, the explanation of why the upgrade is happening becomes a paragraph of two or three sentences, and the four things each employee must do appear as four separate bullets. Both rules belong to the command's list of Slack formatting best practices.